**Worked example: a month-end report from Claude Code usage analytics**

Priya is an Owner on her company's Team plan. Leadership has asked her who is using Claude Code and what the company gets back from it.

She logs in with her Owner account, clicks her name in the lower left corner, and goes to Analytics > Claude Code (claude.ai/analytics/claude-code). The page offers a "Usage" tab and a "Value" tab. The same path works for Owners and Primary Owners on Enterprise plans.

For the first question, she selects Usage and finds the individual usage list, which shows each team member's email address with the total lines of code that person accepted in the current month. She searches for two new hires, then clicks "Export" to generate a CSV file of members' email addresses and total lines of code. She does this on the last day of the month, because usage metrics display the current calendar month and reset at the start of the next one. For trends, she reads the historical visualization, which shows data day by day.

For the second question, she switches to Value. That tab summarizes usage and cost data as estimated productivity lift, cost per commit and estimated annual value. Her finance partner wants to know how those figures are derived, and Priya can show him, since every formula on the tab appears inline. One input doesn't match the company's assumptions, so she clicks it, adjusts it, and the estimates recalculate.